Nadia is adding labels to a transcript viewer so that readers can tell where each turn came from. Her draft labels every user turn "typed by a person" and throws an exception on anything it does not recognize.

The `provenance` field in the Claude Compliance API endpoint `GET /v1/compliance/apps/sessions/local/{local_session_id}/messages` supplies the origin. Null, the common case, means verified content: on an assistant message, content Claude produced during the session; on a user message, content the client sent in a user turn, not necessarily written by a person. Her label therefore overstates things.

Otherwise `provenance.type` is `content_unavailable` (empty `content`, with a `reason` saying why), `client_asserted` (assistant history the client supplied) or `synthetic_marker` (a marker the endpoint generated). Callers should tolerate unrecognized `type` values, so Nadia replaces the exception with a generic fallback label.